Priya maintains a recipe-app backend and a self-hosted Managed Agents server on Docker Compose. Her everyday terminal exports an assortment of variables for local development, including some that begin with `ANTHROPIC_` and a corporate proxy address. She needs to bring the stack up again while fixing risk detection, the feature that checks agent sessions and flags risky ones, and she is about to do it from that same shell.

She should switch to a clean terminal first. Run `docker compose up` for this server only where none of these are set:

- `ANTHROPIC_` variables
- `CMA_` variables
- `SSL_CERT_` variables
- proxy variables

The second condition concerns which Compose files are used. If the stack was started with a `COMPOSE_FILE` value, Priya uses that same value again. If it was started with `-f` options, she passes those same options.